**Which model does the reviewing in the security-guidance plugin, and can I change it with one setting?**

Both model-backed reviews in Claude Code's security-guidance plugin use a Claude Opus model by default. You can change that, but it takes two variables, one per review:

- `SECURITY_REVIEW_MODEL` picks the model for the end-of-turn review, which examines the git diff of what changed during a turn.
- `SG_AGENTIC_MODEL` picks the model for the commit review, the deeper agentic pass that runs when Claude commits or pushes through its Bash tool.

Set both if you want a different model for both reviews. The third layer, the per-edit pattern check, is a string match and involves no model at all.